A real-time debate-practice app written in PHP calls Claude in two ways. One call scores a finished speech in a single response, and another shows a rebuttal word by word. The developer wants separate control over how long scoring may take and how long a rebuttal may stall.

The Anthropic PHP SDK has a different limit for each case, and both are request options measured in seconds. `timeout` applies to non-streaming requests and defaults to 10 minutes. `streamIdleTimeout` decides how long a stream that has already started may go without data before it fails, and its default is 5 minutes. The scoring call is governed by the first, a stalled rebuttal by the second:

```php
use Anthropic\RequestOptions;

$client = new Client(
    requestOptions: RequestOptions::with(timeout: 45, streamIdleTimeout: 30),
);
```

With these values, scoring times out after 45 seconds, and a rebuttal stream fails after 30 seconds without data.